**Q: My Go service has used the `...2025_04_04` beta constant for remote MCP servers with Claude since we first built it. Is that still the right one?**

That constant is deprecated. The MCP connector, the beta Claude API feature that lets Claude call tools on a remote MCP server from the Messages API, requires the beta flag `mcp-client-2025-11-20`. In the Go SDK, the typed constant for that flag is `anthropic.AnthropicBetaMCPClient2025_11_20`, so switch to it.

If you also have Python code, the same flag goes in as a string on the beta namespace: call `client.beta.messages.create(...)` and pass `betas=["mcp-client-2025-11-20"]`. Because the connector is in beta, the flag is a required part of the request.